**I want to narrow a TRES ledger link by our own wallets and also by who we transacted with. Which parameters cover that, and do they take names or addresses?**

Five comma-joined parameters handle this in the `tres-ledger-link` skill of the TRES Finance plugin for Claude Code, and they take IDs or raw addresses. For your side, `internalAccounts` takes the numeric database IDs of organization-owned wallets, and `tags` takes wallet group IDs, or `no-label` for unlabeled. For counterparties, `thirdPartyAccounts` takes the raw address string of an external account, meaning the sender or receiver identifier on a sub-transaction, which is not necessarily a named contact in the system. `customNameLabelTags` takes contact group IDs, and `addresses` takes raw unidentified address strings.